**Our rule has always been "no significant improvement, delete it." Does that hold for a Claude API latency search?**

It's too strict. A measured latency search, which tests many changes on an eval, has a third status besides "kept" and "dropped", named "can't tell". A change gets it when its seconds are within the noise, or when its quality is within the noise of the bar.

What happens next depends on the point estimate. Where it's favorable, the change stays in play and is tried in the combinations, added by itself to the set of kept changes that cost neither quality nor money. Write the status down with a one-line reason, as you would for any other verdict.